The security desk at a regional newspaper reviews suspicious login records with an internal tool that calls Claude in Microsoft Foundry. The paper holds approval for an Anthropic program, but Anthropic has no proof that this Azure setup belongs to the paper.

A linked cloud account supplies that proof. On Azure, the thing to link is the Azure subscription, and the link covers Claude in Microsoft Foundry and no other platform. The developer enters the subscription's ID in the Verification Portal, where organizations request Anthropic's programs. An admin runs a short setup in Azure, and the portal checks the result.

The route would change if the paper sold the tool and its own customers used Claude through it on Claude in Microsoft Foundry. In that case the developer doesn't link the subscription. The Anthropic account team links the Foundry organization instead.